**Security is high stakes, so I assume Vega sends everything through the biggest Claude model. Correct?**

That's mistaken. Vega assigns each layer of its cyber defense pipeline to the Claude model tier that fits it. Confirmed alerts get the deepest reasoning, because that is where the stakes are highest. High-volume jobs such as log analysis and summarization run on lighter, faster tiers. Vega CTO Eli Rozen described the effect: "Customers feel this as speed and precision at scale; our own team feels it as being able to keep unit economics reasonable, while ensuring cyber defense engineers have frontier-level answers where it counts."